**We use Claude in Slack. Which fields in the per-user token report describe that usage, and is the user ID the same as our claude.ai one?**

Claude Tag (Claude in Slack) has three fields in the legacy Claude Enterprise report `GET /v1/organizations/analytics/user_usage_report`: `claude_tag_category` (for example `dm`), `claude_tag_user_id` and `slack_channel_id` (for example `C0123ABCDEF`). Each is populated only when you put it in `group_by[]`.

The IDs differ. `claude_tag_user_id` is a Slack user ID such as `U0123ABCDEF`, not a claude.ai user ID, and it can't be combined with `group_by[]=rbac_group_id` or the `rbac_group_ids[]` filter.

Coverage is limited: Claude Tag usage in Slack channels is left out of this report, and one-to-one direct messages are included only for members who have connected a Claude account.